`GET /v1/compliance/apps/sessions/local` is the Claude Platform Compliance API list of local sessions, which run on users' machines. When a request supplies both a lower bound (`created_at.gte` or `created_at.gt`) and an upper bound (`created_at.lt` or `created_at.lte`), the upper one must come after the lower. Otherwise the endpoint returns a 400 `invalid_request_error` naming both parameters:

```text
created_at.lt must be strictly after created_at.gte.
```

Only the pair `created_at.gte` and `created_at.lte` may be equal. Send a later upper bound, or omit one bound.